A sole practitioner who advises small companies on acquisitions has no boss, and setup forms that ask who approves his work leave him nothing to write. The cold-start interview skill of the corporate-legal plugin, in Anthropic's anthropics/claude-for-legal repository, has a branch for a solo or small firm without a hierarchy. It tells Claude to skip or reframe internal escalation-chain questions. In place of "who approves above your authority," Claude is to ask "when do you bring in outside counsel for a second opinion." The `**Escalation:**` line in the `## Company profile` section of the plugin config is then written around consultation triggers, such as an outside counsel firm or a named senior colleague, not internal approval levels. One question stays: in the M&A module, the interview's section on deals, the "deal lead" question still applies to him.